An identifier that begins with `slws_` in a list of a Bundle's attachments names a Slack workspace, specifically the workspace that the Bundle is attached to. Users of the public beta Anthropic Terraform provider see such values in the results of the `anthropic_beta_claude_tag_bundle_targets` data source. Within its read-only `items` list, the String attribute that contains them is `slack_workspace_id`.

```hcl
data "anthropic_beta_claude_tag_bundle_targets" "by_workspace" {
  bundle_id = "capp_..."
}

output "slws_ids" {
  value = data.anthropic_beta_claude_tag_bundle_targets.by_workspace.items[*].slack_workspace_id
}
```